A developer's Claude Code plugin writes commit messages, so its test needs a repository with staged changes. Each test starts in an empty folder, leaving Claude nothing to describe.

For `claude plugin eval` (Claude Code v2.1.269 or later), the answer is `context.scaffold_script`, a field that exists only in `case.yaml`. It names a Bash script in the case directory that runs in the empty workspace before Claude starts, to create fixture files or a git repository.

```yaml
schema_version: "1.1"
name: commit-message
context:
  scaffold_script: setup.sh
```

```bash
#!/bin/bash
git init
echo "hello" > app.txt
git add app.txt
```

The script runs only when he passes `--scaffold` for that run. It gets a minimal environment and a 120-second limit, and a non-zero exit fails the run.